`/restart` is a Claude Code command that restarts the program and then resumes the session you were in. The restart is what applies an update that has already been installed, so the intended moment to run it is when the footer offers it after an update finishes installing. `/update` is an alias for the same command. It requires Claude Code v2.1.288 or later, a Pro, Max, or Ultra plan, and a native install on macOS or Linux. WSL is not supported.

```text
/restart
```